A facilities analyst named Tomás wants a weekly spreadsheet of every common area his university has in Zoom Phone, plus a detail view when someone clicks a row. He assumes the overview and the detail view will need two separate permissions.

They need only one. The granular scopes reference in the partner-built Zoom plugin (repository anthropics/knowledge-work-plugins) maps each Zoom API endpoint to its granular OAuth scope, the permission string an app requests. According to it, "List common areas" and "Get common area details" share the same read scope, given in two variants:

```
phone:read:common_area:admin
phone:read:common_area:master
```

The listing endpoint has no `list_` prefix in its scope name, unlike some neighbours such as `phone:read:list_common_area_settings:admin`. Tomás can cover both his spreadsheet and his detail view with `phone:read:common_area` in the `:admin` or `:master` form.